An unpopulated `content` field on a listed item in Claude Managed Agents (beta) does not have to mean that the memory, a text document in a memory store, is empty. Population of that field is a setting of the request. Fetching the same memory alone with GetMemory (SDK method `retrieve`) shows the text, since that operation defaults to `"full"`. On list endpoints the caller can ask for `"full"` or `"basic"`. The parameter that takes these values is `view`.